A person who wants to change how Claude Code behaves can do so with mods. Anthropic's changelog announced that the feature is available, describing it as a way to add small TypeScript functions that run before, after, or in place of Claude Code's own actions. The changelog entry is labeled as a feature under Plugins and lists Engineering as its department.